**Q: Can the API hand my request to a backup model automatically if I'm on Claude Haiku 5.5? It's for a small screen-control agent on Google Cloud.**

No. Claude Haiku 5.5 has no server-side fallback, and including a `fallbacks` list in the request returns a 400. Leave the list out.

Check your computer-use tool as well. On Google Cloud and on the Claude API, Claude Haiku 5.5 returns a 400 for a `tools` entry of type `computer_20250124`. Send the newer toolset in its place:

```json
{
  "tools": [{"type": "computer_toolset_20260801"}]
}
```

These are two independent causes, so a request that has both the list and the old tool type needs both fixes.